**`manifest_error_code` signals that nothing was validated**

`manifest_error_code`, together with `manifest_error`, is filled in on a marketplace validation report from the Claude Enterprise Plugins API when validation had nothing to work on. The causes are a source that could not be read, or a `marketplace.json` that is missing, malformed or over a limit. The HTTP request still succeeds, with `valid: false`, because content problems travel in the report. `total_plugin_count` normally states how many plugins `marketplace.json` declares and is `0` when the file could not be read.